During code review at a language-tutoring marketplace, a pull request titled "let Claude also send data to the lesson service" contains this Python argument:

```python
match={"methods": ["POST"]}
```

The reviewer should reject it. The argument goes to an update of a Claude Tag domain entry, the rule that allows or blocks Claude's requests to a host, in the Claude Tag API beta for Claude Enterprise organizations. An update doesn't append to lists: each list in the request overwrites the stored list completely. This allow entry currently holds the defaults `GET`, `HEAD`, and `OPTIONS`, and the change would leave only `POST`. The fix spells out everything that must survive:

```python
match={"methods": ["GET", "HEAD", "OPTIONS", "POST"]}
```

Other lists, such as `match.hosts`, behave the same way when they are sent. A field that is left out of the request altogether keeps its value.